**`anthropic-version` on the RBAC group members call: required or not?**

It is optional. The Claude API's List RBAC Group Members endpoint, `GET /v1/organizations/rbac_groups/{rbac_group_id}/members`, accepts `anthropic-version` as a string header but does not mark it as required. Anthropic's curl example for this endpoint does include it, with the value `2026-10-21`:

```bash
curl https://api.anthropic.com/v1/organizations/rbac_groups/$RBAC_GROUP_ID/members \
    -H 'anthropic-version: 2026-10-21' \
    -H "Authorization: Bearer $ANTHROPIC_API_KEY"
```

The second header in that request carries the API key as a Bearer token. Whether or not you send the version header, the call works only for Claude Enterprise organizations, because the RBAC Groups API is limited to them.